Late on a Thursday, a junior developer named Kwame opens a pull request that changes a single word: the type of a workspace block in his team's Terraform, switched to the beta variant. His reviewer asks whether that edit is really enough.

It is not, and it can be destructive. In the Anthropic Terraform provider (public beta), changing only the type in a `resource` block from `anthropic_workspace` to `anthropic_beta_workspace` does not move the workspace. While `deletion_protection` is on, that plan fails. With it off, the plan archives the existing workspace and creates another one.

To keep the same workspace, Kwame adds a `removed` block with `lifecycle { destroy = false }` for the old address and an `import` block for the new one. On Terraform before 1.7, he runs `terraform state rm` on the old address and `terraform import` on the new one.